**Q: Hi! I'm new to Claude Managed Agents and I'm building in Java. I'd like to try workflows and a multiagent setup. Which version of the Anthropic Java SDK should I look for?**

A: Look for 2.71.0 or later. Version 2.71.0 of the Anthropic Java SDK, released on 2026-10-09, added workflows, multiagent configuration and thread status filtering to Managed Agents.

It included three more things: types for the Chat and Cowork unified analytics metrics, an `options()` method that reads a client's configured options, and acceptance of nested union values in single-argument factories. The release from the day before, 2.70.0 (2026-10-08), had added getters and builders to the structured output classes.